When someone wants a PowerPoint template converted into something reusable, so that later decks can be built from it, the request calls for a skill-making tool rather than a deck-making one. A one-off request for an actual presentation should go to the `pptx` skill. The conversion job, and only that job, is handled by ppt-template-creator, which Anthropic ships in the financial-analysis vertical plugin of the anthropics/financial-services repository on GitHub. What it produces from the user's template is a self-contained skill.